**Q: `/web-setup` doesn't show up in my Claude Code terminal. We're on Enterprise. Is my install broken?**

Check your organization's Quick setup setting first. On Team and Enterprise plans it's off by default, and while it's off, Claude Code hides `/web-setup`, the command that connects GitHub for cloud sessions by sending your local `gh` CLI token to your Claude account.

Once an Owner turns Quick setup on, three things change for members:

- They can connect GitHub with `/web-setup`.
- Browser onboarding skips the prompt to install the Claude GitHub App.
- Browser onboarding creates the **Default** cloud environment for them instead of showing the environment form.

Separately, organizations with Zero Data Retention enabled or the HIPAA configuration applied can't use `/web-setup`.